# Worked example: reading one Security posture activity

A request to the Claude Compliance API Activity Feed (`GET /v1/compliance/activities`) returns activities as the elements of a `data` array. Suppose one element is this Security posture activity:

```json
{
  "id": "activity_01Hq7ZtYc4Vb2NmKx8RsPd3W",
  "type": "org_security_control_attestation_updated",
  "created_at": "2026-10-20T15:04:00.220114Z",
  "organization_id": "org_01JuY4bkwkH1x4PodBJaWmh2",
  "organization_uuid": "91012d09-e48b-438e-a489-1bebfd8fa6f9",
  "actor": {
    "type": "user_actor",
    "email_address": "priya@example.com",
    "user_id": "user_01WxYzAbCdEfGhJkMnPqRsTu",
    "ip_address": "192.0.2.34",
    "user_agent": "Mozilla/5.0..."
  },
  "control": "directory_sync_enabled",
  "action": "attested",
  "status": "accepted_risk"
}
```

The activity shows nine top-level fields: `id`, `type`, `created_at`, `organization_id`, `organization_uuid`, `actor`, `control`, `action` and `status`. Five of them answer the questions an analyst asks first.

**Which control?** `control` is `directory_sync_enabled`. A security control is one recommended setting or practice.

**What happened?** `action` describes what happened to the control's attestation, meaning a person's recorded statement about that control. The value `attested` says that an attestation was recorded where the control previously had none.

**What did the statement say?** `status` holds the attestation's value. `accepted_risk`, displayed as Accepted risk, means that the control is not in place and that the organization accepts the risk.

**Who made it?** In this `attested` activity the `actor` has type `user_actor` and identifies the person who attested by `user_id` and `email_address`. An `ip_address` and a `user_agent` appear as well.

**When?** Here `created_at` is the moment the person attested.

Put together, the activity says that priya@example.com, at 15:04 UTC on 2026-10-20, recorded an attestation for `directory_sync_enabled`, which had none, stating that the control is not in place and the risk is accepted.